An endpoint, parameter, or response property that lies outside the documented Claude API does not force you to leave the library you already use. Although its types are built for the documented API, the Anthropic Python SDK remains usable in all three cases. For response properties, as an example, an extra field is read as an attribute such as `response.unknown_prop`, and `response.model_extra` returns all extra fields as a dict.